**Q: Which meeting states does the Zoom plugin's Windows example handle when the meeting status changes, and what happens with any others?**

The full-implementation example in the Zoom plugin's Windows Meeting SDK guide writes `MeetingServiceEventListener::onMeetingStatusChanged(MeetingStatus status, int iResult)` as a `switch` on `status`. Five cases are named: `MEETING_STATUS_IDLE`, `MEETING_STATUS_CONNECTING`, `MEETING_STATUS_INMEETING`, `MEETING_STATUS_ENDED` and `MEETING_STATUS_FAILED`. Each one logs a line beginning with `[MEETING] Status:`. Any other value falls to the `default` case, which logs it as an unknown status together with the value:

```cpp
default:
    std::cout << "[MEETING] Status: UNKNOWN (" << status << ")" << std::endl;
    break;
```